**If-then rules for delivering the agent identity key to the server**

The signing key that self-hosted Claude Managed Agents uses for agent identity tokens starts out in an `agent-identity` directory at the top of the extracted archive. What happens next depends on the deployment. Apply every rule whose condition is true.

*If you run Docker Compose and the archive has a `compose` directory,* move the key's directory there:

```bash
mv agent-identity compose/agent-identity
```

*If you run Docker Compose,* edit the `cma-server` service in `docker-compose.yml`: the `volumes: *server_mounts` line goes away, and the commented `volumes:` block under it becomes active.

*If someone customized `x-server-mounts`,* repeat those customizations in the newly active block. After the edit, `cma-server` ignores that list.

*If you run Docker Compose on anything other than Docker Desktop on macOS or rootless Docker,* go to the directory that holds `agent-identity` and make root its owner:

```bash
sudo chown -R root:root agent-identity
```

*If you run Kubernetes,* skip the rules above, create the secret, and set `server.agentIdentity.secretName` to `cma-agent-identity` in the values file of the server chart:

```bash
kubectl -n cma-server create secret generic cma-agent-identity --from-file=agent-identity/signing-key.pem
```

Once the settings file has its `agent_identity` section, one closing rule applies.

*If you are completing the setup in a Compose stack,* use `docker compose up -d` from the Compose file's directory, not a restart.

*If you run Kubernetes, or only the settings or key files changed,* use the procedure for applying a change to the settings file.